**Input validation approaches in the command-development reference**

The command-development reference of the plugin-dev plugin (`plugin-features-reference.md` in anthropics/claude-plugins-official) states that Claude Code plugin commands "should validate inputs before processing". It names three validation approaches. The first is bash validation using `grep` or `test`. The second is inline validation, written into the command's prompt. The third is script-based validation. Input validation is the first of the reference's validation patterns.